**Worked example: auditing three services for outdated Claude models**

A developer inherited three services in October 2025 and listed what each one called.

| Service | Model | Sampling settings |
|---|---|---|
| Email tagger | Claude 2.1 | `temperature` |
| Report writer | `claude-3-5-sonnet-20241022` | `temperature` |
| Planner | Claude Opus 4 | `temperature` and `top_p` |

**Email tagger.** Its logs held nothing but errors since midsummer. Anthropic had retired Claude 2.1 on July 21, 2025, together with Claude 2.0 and Claude Sonnet 3, and all requests to those three models returned an error afterward. The service needed a different model before it could work at all.

**Report writer.** This one had a deadline. Anthropic announced on August 13, 2025 that both Claude Sonnet 3.5 models, `claude-3-5-sonnet-20240620` and `claude-3-5-sonnet-20241022`, were deprecated and would be retired on October 28, 2025. The developer switched it to the recommended target, Claude Sonnet 4.5, whose ID is `claude-sonnet-4-5-20250929`.

**Planner.** The team wanted Claude Opus 4.1, launched on August 5, 2025 as an incremental update to Claude Opus 4 with enhanced capabilities and performance improvements. The planner's two sampling parameters stood in the way, because a Claude Opus 4.1 request could specify `temperature` or `top_p`, but not both. The developer kept `temperature` and deleted `top_p`.

One leftover remained in the planner: a throttle tuned in June. Anthropic had increased Claude API rate limits for Claude Opus 4 on July 24, 2025, a week after the July 17 increase for Claude Sonnet 4, and accounts with usage tier 1–4 rate limits received both immediately with no action needed. The June numbers were therefore stale, and the developer flagged the throttle for review, noting that the July 24 increase named Claude Opus 4, not Claude Opus 4.1.